**Same agent, paused for the second time this week. We run Claude Managed Agents self-hosted with risk detection on, and an admin resumed it on Monday. Is this a bug?**

Most likely it's the expected behavior. Risk detection on a self-hosted Managed Agents server has a rule called "Pause agents automatically". Resuming lets the agent run again, but if the agent still meets that rule, the next check can pause it again. Monday's resume didn't change whether the agent matches the rule.

Compare the agent against the "Pause agents automatically" rule to see why it still qualifies. Each new resume also needs an administrator, because only an administrator can resume an agent that risk detection or an administrator paused.